**The internal-comms Skill: Purpose and Scope**

Skills are folders of instructions, scripts and resources that Claude loads dynamically to improve its performance on specialized tasks. Anthropic keeps a collection of them in its GitHub repository anthropics/skills, where each skill is self-contained in its own folder with a `SKILL.md` file. The internal-comms skill is one of these, and its file sits at `skills/internal-comms/SKILL.md`.

The skill is a set of resources for writing all kinds of internal communications in the formats that the user's company likes to use. Its description is written in the user's voice and states both the purpose and the trigger:

```yaml
name: internal-comms
description: A set of resources to help me write all kinds of internal communications, using the formats that my company likes to use. Claude should use this skill whenever asked to write some sort of internal communications (status reports, leadership updates, 3P updates, company newsletters, FAQs, incident reports, project updates, etc.).
```

The second sentence of that description tells Claude when to use the skill: whenever it is asked to write some sort of internal communication. Seven kinds are named, which are status reports, leadership updates, 3P updates, company newsletters, FAQs, incident reports and project updates. The closing "etc." shows that these seven are examples and that the list is open.

One item on the list needs a definition. In the internal-comms skill, a 3P update is a team update, and the three Ps stand for Progress, Plans and Problems.